**Q: Long back-and-forth conversations, Claude API. Which message gets the cache marker: the first one or the latest?**

The latest. Put the `cache_control` breakpoint on the last content block of the most recently appended turn:

```json
// Last content block of the last user turn
messages[-1].content[-1].cache_control = {"type": "ephemeral"}
```

A breakpoint caches the rendered prompt up to its position, so marking the newest turn covers the conversation so far. Each subsequent request then reuses the entire prior conversation prefix. A marker on the first message alone would end the cacheable prefix there. Prompt caching is a prefix match on exact bytes, so the reuse depends on the earlier content staying unchanged: an edit to an old turn invalidates everything after it.